# From capture to message: the input side of an Anthropic SDK accumulator test

This walk-through follows one shared fixture case in the `fixtures/` directory of anthropics/anthropic-sdk-php, the repository of the Anthropic SDK for PHP. The cases test the streaming accumulator, which is the code that turns streamed `message_*` and `content_block_*` events into the message that the non-streaming endpoint would return.

**Step 1: the capture.** Each case has a file named `<case>.txt` that holds a raw HTTP streaming response, kept verbatim. Its content is what this command writes to a file:

```sh
curl -N -D - .../v1/messages
```

**Step 2: the contents.** Read from the top, the file has a status line, the response headers, a blank line, and then the `text/event-stream` body. That body is made of `event:`/`data:` frames, and it includes the `ping` and `message_stop` frames.

**Step 3: the replay.** A test feeds the capture through a mock transport and consumes it via the SDK's real streaming entrypoint.

**Step 4: the layers exercised.** Because the real entrypoint does the consuming, the whole path runs: HTTP, SSE (server-sent events) decoding, the stream wrapper, response headers, and accumulation.

**Still to come.** A `util/` directory in the fixtures is reserved for an upcoming assertion-helper package. That package is meant to cover case discovery, capture parsing, and the deep-subset assertions that the primary tests will use to compare the expected message with the accumulated one. Its API is under design, and for now the directory contains only a stub.